**Q: Surely Bedrock from Ruby means a different `require` and a different request format than the Claude API?**

Less changes than you'd expect. You still write `require "anthropic"`, and Amazon Bedrock's `bedrock-mantle` endpoint takes the same Messages API request shape. The differences are the client class, `Anthropic::BedrockMantleClient`, which takes `aws_region:`, and the `anthropic.` prefix on the model ID. This example asks Claude Opus 5.5:

```ruby
require "anthropic"

client = Anthropic::BedrockMantleClient.new(aws_region: "us-east-1")

message = client.messages.create(
  model: "anthropic.claude-opus-5-5",
  max_tokens: 1024,
  messages: [{role: "user", content: "Hello, Claude"}]
)

text_block = message.content.grep(Anthropic::Models::TextBlock).first
puts text_block.text if text_block
```

The `grep` keeps only text blocks, `.first` takes the earliest, and the `if` guard skips printing when none exists. Add the gems with `bundle add anthropic` and `bundle add aws-sdk-core`.